When Anthropic has verified the identity of a plugin's developer, the Claude marketplace shows the developer tier as Verified. One plugin carrying this tier comes from MakeBox AI and handles contact work in GoHighLevel, such as finding people, spotting duplicates and adding new contacts. It is listed under the name Contact Manager for GoHighLevel.